Leaving failed continues and retries out of a benchmark would hide part of the wait that a threaded Claude API conversation produces, so they stay in. The figure to read is time to first token on every call after the opening one, paired with the bytes each request carried, a number much steadier than elapsed seconds. Together these readings evaluate a message thread, the feature that lets follow-up calls omit history already sent.